Order by Cash App is a plugin listed in the Claude marketplace on claude.com. It brings local food ordering into Claude, which means a user can find local food spots and place an order by way of a conversation. The listing sums this up in its tagline, "Discover local food spots and order with a conversation", and offers an Add to Claude link.